Before his nonprofit adopted Terraform, Arjun had already created a volunteer-scheduling note. He now wants Terraform to manage that existing note instead of creating a second copy.

The note is a memory, a text document at a path inside a memory store, and the Anthropic Terraform provider manages memories with the `anthropic_beta_memory` resource. Import is supported through the `terraform import` command. The import ID is composite: the memory store ID (`memstore_...`) and the memory ID (`mem_...`), joined by a slash, with the store first.

```shell
terraform import anthropic_beta_memory.example_beta_memory '<memory_store_id>/<memory_id>'
```

Arjun replaces both placeholders with his real IDs and uses the address of his own resource block in place of `anthropic_beta_memory.example_beta_memory`. The memory ID stays the same when the note's path changes, so a past rename does not alter it.